**Claude Code blocked a tool call with "a hook changed this call's input after auto mode reviewed it", and then blocked the next few calls too. Did my hook make the command unsafe?**

The denial makes no claim about safety. `a hook changed this call's input after auto mode reviewed it` means the server reviewed the call for auto mode, and afterward a hook or a mod altered the call's input. What the server reviewed no longer matches what would run, so the review doesn't cover it.

The extra denials are a known follow-on effect. Calls that come later in the same Claude response can be refused with this reason:

```text
another call in this response was changed after auto mode reviewed it, or could not be confirmed unchanged
```